**I always thought Terraform's destroy meant "deleted" across the board. A colleague says our Bedrock agent would only be archived, so could we bring it back later?**

Your colleague is right about archiving, but it isn't a way back. With the Anthropic Terraform provider on Claude Managed Agents on Amazon Bedrock, `terraform destroy` archives an `anthropic_beta_bedrock_agent` permanently. The two memory types end differently: `anthropic_beta_bedrock_memory_store` and `anthropic_beta_bedrock_memory` resources are deleted. All three types call beta APIs.

A safeguard stands in front of this. Bedrock agents and memory stores have deletion protection, the `deletion_protection` argument, which defaults to `true`. While it's on, a `terraform destroy` that would destroy one of them fails at the plan, and nothing is destroyed.